An infrastructure developer manages Claude apps gateway on AWS with Terraform and must make Amazon Bedrock spend traceable to individual developers. The gateway's `assume_role` setting does this (gateway on Claude Code v2.1.281 or later), and it needs a second IAM role. Next to the task role in the example deployment, she adds three resources:

```hcl
resource "aws_iam_role" "bedrock_user" {
  name = "claude-gateway-bedrock-user"
  assume_role_policy = jsonencode({
    Version = "2012-10-17"
    Statement = [{ Effect = "Allow", Action = "sts:AssumeRole", Principal = { AWS = aws_iam_role.task.arn } }]
  })
}
resource "aws_iam_role_policy" "bedrock_user_invoke" {
  role   = aws_iam_role.bedrock_user.id
  policy = aws_iam_role_policy.bedrock_invoke.policy
}
resource "aws_iam_role_policy" "task_assume_bedrock_user" {
  role   = aws_iam_role.task.id
  policy = jsonencode({
    Version = "2012-10-17"
    Statement = [{ Effect = "Allow", Action = "sts:AssumeRole", Resource = aws_iam_role.bedrock_user.arn }]
  })
}
```

The first creates the role and trusts the task role. The second gives it the same Bedrock invoke policy that the task role has. The third lets the task role assume it. She then sets `assume_role` with `session_name: email` on the Bedrock upstream.